"The Claude Code guide for startups" (August 20, 2026) reports a pattern heard repeatedly in its interviews with more than a dozen startups. A team builds an internal agent with Claude Code and then dogfoods it, meaning the team uses it internally. Depending on the response, the agent is promoted to a customer-facing product, often using the Claude API, SDK, or Claude Managed Agents.